The Form Creator plugin for Claude handles existing Jotform forms as well as new ones. According to its listing in the Claude marketplace, it can find a form that already exists, preview it, and edit its fields or notifications. The listing also says that Form Creator can get a share link or an embed code for the form.